**Q: Anthropic Terraform provider, RBAC role lookup: what fields come back?**

The `anthropic_beta_rbac_role` data source returns five read-only attributes for the RBAC (role-based access control) Role that you identify with `rbac_role_id`:

- `id`: the role's ID, a String
- `display_name`: the role's name, a String
- `source`: nested attributes saying whether the role is built-in or custom
- `created_at`: when the role was created, a String
- `updated_at`: when the role was last updated, a String

Read-only means you reference these values elsewhere in your configuration but don't set them in the block:

```hcl
data "anthropic_beta_rbac_role" "example" {
  rbac_role_id = var.role_id
}

output "role_name" {
  value = data.anthropic_beta_rbac_role.example.display_name
}
```

The provider is in public beta, so breaking changes may require updates to your configuration.